**Q: I do most of my programming in the terminal and I like trying new releases early. If I get Claude Ultra, do I need a second subscription for Claude Code?**

One subscription covers it. The Claude Ultra plan includes access to Claude Code, which you can use for your terminal-based coding workflows under one unified subscription. Ultra also addresses your interest in new releases through priority access: subscribers are among the first to experience new models, features, and products. Ultra is a paid plan for individual consumers and costs $200 per month on the web, with mobile pricing that may vary by app platform. Organizations that want Claude for a team should look at the Team and Enterprise plans.